A new team member can learn about ongoing projects from channel history, shared documents and related email threads. A meeting briefing can collect key decisions and recent updates. Blockers, status updates and progress can be gathered across channels, and team discussions can be formalized into documentation. On October 1, 2025, Anthropic named these four jobs (onboarding support, meeting preparation, project coordination and creating documentation) as uses for Claude when Slack is connected to it through the Slack connector.